**Worked Example: Editing a Draft to math-olympiad's Conventions**

Consider a verified proof whose draft follows the order of discovery. The edits below apply the Presentation Pass Prompt and style conventions in presentation_prompts.md, part of the math-olympiad skill in Anthropic's claude-plugins-official repository.

**Reorder.** The draft reaches its main claim only at the end. The rewrite opens with the main statement, gives the one idea that makes it work, and only then supplies details. The prompt holds that there is almost always exactly one genuinely clever step, so that step is isolated and the rest looks routine by contrast.

**Name the steps.** A bare "Step 3" becomes "**Step 3: Fourier inversion and translation invariance.**" The name promises the reader what the block accomplishes. A reduction ends with "We are reduced to showing that…".

**Fix the citation.** The phrase "by a well-known theorem" is replaced by a precise reference in the style of (Jacquet–Piatetski-Shapiro–Shalika, 1981).

**Sort the equations.** The equation a step produces is displayed, and the algebra leading to it stays inline.

**Sharpen the bound.** The draft shows $d \ge n/k$ where $d \in \mathbb{Z}$. Because $d$ is an integer, the rewrite states $d \ge \lceil n/k \rceil$, which the conventions call "Free sharpness."

**Mark the contradiction.** If the argument is by contradiction, it begins plainly with "Suppose, for contradiction, that…" and flags the collision just as plainly: "We are led to the contradiction $0 > 0$."

The prompt's target for the finished text has two readers in mind. A strong grad student could reconstruct every suppressed detail, and a professor could skim the step names alone and nod.